A second-hand bookshop generates two-sentence shelf blurbs from a C# service. The owner wants the model to skip its reasoning on such small jobs, or at least to cap it at a fixed number of tokens. On Claude Opus 5.6, both attempts fail.

Thinking, the reasoning Claude does before it answers, is always on for Claude Opus 5.6, Claude Sonnet 5.6 and Claude Opus 5.5. In the Anthropic C# SDK, sending `ThinkingConfigDisabled` to these models returns a 400 error at every effort level, and a thinking budget returns a 400 too.

The setting that controls how deeply these three models think is `OutputConfig.Effort`, which defaults to `medium` on all of them. The bookshop's developer removes the disable and budget code, leaves `Thinking` out of `MessageCreateParams` (or sends the equivalent `ThinkingConfigAdaptive`), and adjusts depth through `OutputConfig.Effort` alone.